Only one kind of actor is defined for Academy Enrollments in the Claude API's beta organization endpoints, where an enrollment is one member's record in one Claude Academy course. That lone variant is the user actor, `BetaAcademyEnrollmentUserActor`. By comparison, the enrollment status type has four variants. The type that resolves to the user actor is called `BetaAcademyEnrollmentActor`.